A redact setting on Claude Code's self-hosted Agent Proxy restricts how far back you can roll an update. With a redact setting on, don't roll back to a version from before you set it. An older proxy can ignore the setting and send the real values instead.